Diego is adding captions to a language school's Zoom tool. He asks for the spoken text and receives the result 12, while a teammate who mistyped a number receives 14. They want to know whether these are the same failure.

They differ. RTMS_STATUS_CODE, the Zoom RTMS enum of result codes listed in the partner-built Zoom plugin for Claude, uses 9 to 13 to say that a stream type is not supported: 9 STATUS_MEDIA_TYPE_AUDIO_NOT_SUPPORT for audio, 10 STATUS_MEDIA_TYPE_VIDEO_NOT_SUPPORT for video, 11 STATUS_MEDIA_TYPE_DESKSHARE_NOT_SUPPORT for screen share (called deskshare in the name), 12 STATUS_MEDIA_TYPE_TRANSCRIPT_NOT_SUPPORT for transcript and 13 STATUS_MEDIA_TYPE_CHAT_NOT_SUPPORT for chat. Diego's 12 therefore means that the transcript stream is not supported. His teammate's 14, STATUS_MEDIA_TYPE_INVALID_VALUE, means that the media type value itself is invalid.